**In what order do I enroll my Google Cloud project in Enterprise Frontier Safeguards?**

*We resell Claude from our own Google Cloud project. Storage is active. Do I flip the EFS switch in Google's console now?*

Anthropic comes first, Google second. Enterprise Frontier Safeguards (EFS), in beta (Preview on Google Cloud), stores retained prompts and responses in your own Cloud Storage bucket. For Claude Models on Google Cloud (Google managed), enroll the project that calls Claude:

1. In Anthropic's Verification Portal, open **Enterprise Frontier Safeguards** under **Programs**.
2. Under **Google Cloud projects**, turn on your project. If it's missing from that list, ask your Anthropic account team.
3. Ask the Anthropic account team to have Google enroll the project in EFS.

The Google enrollment is therefore a request that you route through your Anthropic account team.